**When someone else publishes a newer artifact version first**

Suppose an editor, or a second session of your own, publishes a new version of an artifact while Claude is working on it in Claude Code. Claude's publish is then turned away, since the artifact has a newer version. If Claude sends the same thing again later in the session, the repeat can be halted too, and the red line under the Artifact call starts with `Not published: Claude sent the same content again`.